A process server hands papers to the front desk of a logistics firm, requiring it to produce records in a lawsuit between two other businesses. The deputy general counsel wants a first analysis of the request and a start on the grounds for pushing back.

The litigation-legal plugin, published in Anthropic's anthropics/claude-for-legal repository, handles a subpoena served on the company with one command, where `[path]` points to the document:

```
/litigation-legal:subpoena-triage [path]
```

Two outputs result. The first is `triage.md`, an analysis of scope, merit, options and recommendation. The second is an objections memo. This differs from the plugin's command for a demand letter received, which pairs the triage with an optional response draft. The memo, like every output of the plugin, is a draft for attorney review, and she verifies it before relying on it.